A freelance web developer named Tomás updated the `claude` command in his terminal this morning, yet local sessions in the Claude Desktop **Code** tab still report an older Claude Code version. He is about to reinstall the terminal tool, which would change nothing.

The two installs are separate. For local sessions, the Code tab uses its own copy of Claude Code, and the desktop app is what downloads and updates it. Its version can therefore differ from the terminal's, and updating either one leaves the other as it was.

To move local sessions forward, Tomás updates Claude Desktop (**Claude > Check for Updates…** on macOS, **Help > Check for Updates…** on Windows, or the Microsoft Store for a Store install) and then starts a new session. Typing `/status` there and reading the **Claude Code** row shows which version he now has.